**Is there a checklist for working out why a Claude Tag credential has `read_only` set to `true`?**

Three causes are possible, so check each one:

1. **Type.** Its `auth.type` isn't among the four that the Claude Tag API can add: `bearer`, `basic`, `gcp_service_account_key` and `oauth2_jwt_bearer`.
2. **Settings.** It has a setting that the API lacks, such as a limit on HTTP methods, another port, or extra JWT claims.
3. **Status.** Claude can't use it, because it's waiting for approval or isn't enabled in claude.ai.

Any one of them is enough. While the flag is `true`, the API can still read the Bundle credential, but updates and deletes return `400` with `credential_read_only`, and people make those changes in claude.ai. The API is in beta, for Claude Enterprise organizations only.